Showing veloVI's RNA velocity on a UMAP takes a graph and a plot in the scvi-tools skill of Anthropic's bio-research plugin, both from scvelo (`scv`). The graph is computed with `scv.tl.velocity_graph(adata, vkey="veloVI_velocity")`. For streamlines, the skill calls `scv.pl.velocity_embedding_stream`. For one arrow per cell, with `arrow_length=3` and `arrow_size=2`, it calls `scv.pl.velocity_embedding`. Each plotting function is given `basis="umap"` and `vkey="veloVI_velocity"`.